**Q: What does a plain monthly Claude Team plan charge look like? Say 10 Standard seats, nothing fancy.**

The Claude Help Center's billing example covers that exact case. The billing cycle begins on January 1, and on that day the Team plan has 10 Standard seats. At $25 per seat, the calculation is $25 × 10 seats = $250, due on January 1. The charge falls on the first day because monthly Team plans bill for the seat count at the beginning of each cycle. Two cautions apply: the $250 does not include taxes, and the example uses monthly prices that are subject to change. The figures are US prices, so check claude.ai/upgrade for your location.